The Compliance API Activity Feed keeps its records for 6 years, and Anthropic, not your organization, controls that period. A longer legal-hold or audit horizon for activity metadata calls for a copy of your own: write Activity Feed pages to your archive at the time you ingest them. Apply the same practice to local session transcripts (sessions on users' machines) when the horizon for them exceeds 6 years.